**Q: PHP dev here. Our Claude API calls pass conversation turns as plain associative arrays. With the per-role message classes that come with API version `2026-10-21`, can I drop the `'role'` key from those arrays?**

Keep it. In the Claude PHP SDK release that uses API version `2026-10-21`, a message written as an array needs no change, and that includes its `'role'` entry, which is still required:

```php
['role' => 'user', 'content' => 'Hello, Claude']
```

If you prefer objects to arrays, look for the message classes, such as `UserMessageParam`, in the `Anthropic\Messages` namespace. The beta counterparts, such as `BetaSystemMessageParam`, live in `Anthropic\Beta\Messages`. One caveat for arrays: a `'role'` given as a `Role` enum case still runs, but PHPStan now reports it, so write the string.